**Writing tests for our Claude Tag client. When zero data retention and non-US data storage both describe an organization, do I mock a 503 or a 403 for a Bundle addition?**

Mock `403` with `compliance_configuration_restricted`. The Claude Tag API (beta, Claude Enterprise only) ranks its organization restrictions, and the first one that matches determines the response. A restricted compliance configuration, of which zero data retention is one example, ranks first. The `503` for data stored outside the US therefore doesn't appear for that organization. The same ordering holds when the second restriction is a customer-managed encryption key (CMEK): with a restricted compliance configuration also in place, adding to a Bundle gets the compliance `403`, not `cmek_operation_unsupported` or `cmek_not_ruled_out`.